**What's the `20251001` in `claude-haiku-4-5-20251001`? Should I be writing that?**

Those digits are the date portion of the full ID for Claude Haiku 4.5. The Claude API has two identifiers for that model: the dated full ID `claude-haiku-4-5-20251001` and the shorter alias `claude-haiku-4-5`. Write the alias. Anthropic recommends aliases wherever one is available, and Claude Haiku 4.5 has one.

This string is also a one-off. Claude Haiku 4.5 is the only current Claude model with a full ID listed; the rest, including Claude Haiku 5.5 (`claude-haiku-5-5`), are listed by alias alone. Copying the date pattern onto another model produces a constructed ID, and incorrect IDs cause API errors.